JSON keyed by field name, with `type`, `x` and `y` for each field, is what `python scripts/analyze_form.py input.pdf > fields.json` produces in Anthropic's example PDF Agent Skill on Claude Platform:

```json
{
  "field_name": {"type": "text", "x": 100, "y": 200},
  "signature": {"type": "sig", "x": 150, "y": 500}
}
```

The Skill's instructions print this format beside the command. They treat `validate_boxes.py` ("Check for overlapping bounding boxes") similarly, giving its name in bold, that short purpose, and the bash line `python scripts/validate_boxes.py fields.json`. These entries sit under the heading "Utility scripts".